Build is the Claude API usage tier whose standard per-minute maximums fall into three patterns. Claude Opus 5.6/5.5, Sonnet 5.6/5.5, and Haiku 5.5 each have 10,000 requests per minute (RPM), 5,000,000 input tokens (ITPM), and 1,000,000 output tokens (OTPM). Claude Opus 5, Opus 4.x, Sonnet 5, Sonnet 4.6, and Haiku 4.5 keep those token figures but stop at 5,000 RPM. For Claude Fable 5.2 and for the Fable 5.1/Fable 5 group, the numbers are 10,000 RPM, 1,500,000 ITPM, and 300,000 OTPM each.